# Briefing: what the legal-clinic plugin keeps, reads and can reach

**Subject.** The legal-clinic plugin for law school clinics, in Anthropic's claude-for-legal GitHub repository, as described by its setup skill, cold-start-interview.

**What it keeps.** The plugin maintains three things. The clinic profile records practice areas, the supervision model and house templates. Per-case files hold intake, deadlines, the comms log and handoff memos. A review queue serves the supervisor.

**What feeds the profile.** Setup draws on the supervising attorney's answers and on documents uploaded during the interview: the handbook, filing guides, local rules, intake forms and example case files. It leaves personal Claude history, other conversations and the home-directory CLAUDE.md unread. Details mentioned earlier in the current conversation are added only after Claude asks, and the configuration gains nothing that the attorney did not type or approve.

**What it can reach.** Install scope may limit file access. Ahead of orientation, the skill has Claude give a single warning if the working directory sits inside a project, since a project-scoped plugin can read only files in that directory. The user either carries on and moves files into that folder or pauses to reinstall user-scoped, following QUICKSTART.md. No warning appears when the working directory is the home directory.

**What depends on it.** The configuration is read by `/ramp`, `/client-intake`, `/draft`, `/client-letter` and `/status`. According to the skill, a generic configuration hands students a default supervision model, default filing conventions and a generic client-letter tone, which costs the first week of a semester in corrections. Specific answers, it says, reduce what a new student has to unlearn.